**I added a telemetry destination in the Claude Console, but no Claude API spans are showing up in my tracing backend. Where do I start?**

Start with workspace coverage. A destination is the setting that gives the Claude API your observability platform's OTLP endpoint and credentials, and the API exports OpenTelemetry spans for a workspace only when an enabled destination covers that workspace. Confirm that the destination is enabled, and that the workspace your requests run in is one it covers.

If you only just added the destination or extended it to that workspace, wait a little. Once a destination begins covering a workspace, that workspace's spans can need up to a minute to arrive.